At an automotive software supplier on Claude Enterprise, engineers paste their agent conversations into a shared folder after each incident review. Some forget, and a tooling developer wants to gather those conversations from code.

The Claude Compliance API can list the sessions that users run in Claude apps and agents, such as Cowork and Claude Code, and retrieve their transcripts. A Compliance Access Key with the relevant scope is required.

Two groups of endpoints apply, both serving Claude Enterprise data only. Local session endpoints return transcripts of sessions on users' machines, captured while users are signed in with their Claude Enterprise account. Remote session endpoints return transcripts such as Cowork sessions started on claude.ai web or mobile. The developer lists the sessions, retrieves the relevant transcripts, and sends the `anthropic-version` header, for example `2026-10-21`, on each request.